`contact_center_attachment:read:admin` is a classic OAuth scope for Zoom Contact Center. The description given for it is "View your contact center attachment information", and exactly one API is associated with it, Get an engagement's attachments. It appears under the Contact Center heading of the classic scopes reference in the oauth skill of the Zoom plugin, part of the anthropics/knowledge-work-plugins repository.